A person who wants to start speaking to Claude right away from the iPhone Home Screen can tap a microphone button that opens the Claude app in dictation mode. Alongside it, a chat button begins a new conversation, and a camera button captures a photo for Claude to analyze. These three buttons make up the Claude widget, part of Claude for iOS on iOS 18 or later. It can also be placed in Today View, and anything started from it counts toward the user's usage limit.